One pass through the pages of a local session transcript in the Compliance API, called a walk, has 24 hours of cursor life counted from when that pass began. After that, the client has to start over by omitting `page`. The second pass can return fewer messages, because it reflects the retention boundary at the time it starts and leaves out anything that aged past retention in between. On Claude Platform, `GET /v1/compliance/apps/sessions/local/{session_id}/messages` signals this case with a 400 whose message begins `The page cursor has expired.`